A backend developer adds a model to the list in her project's Claude Code settings, but it never becomes selectable on her work laptop. On her personal machine, the same edit works and combines with the entries in her user settings.

The difference is how Claude Code merges `availableModels`, the allowlist of models users can switch to. When the managed settings that Claude Code applies define `availableModels`, that list alone applies, unless a host platform replaces it. Her company's managed list therefore leaves no room for her project entry, and the change has to be made in the managed list. When managed settings don't define the key, as on her personal machine, the lists from user, project and local settings are concatenated and deduplicated.

Older behavior differed: before Claude Code v2.1.175, entries from lower-precedence scopes merged into the managed list.